A sales manager finds her forecast artifact in an unfamiliar folder in Claude and is sure she never put it there. To check many such complaints at once, the company's admin had been comparing names by hand against a list of artifact owners. The Compliance API makes that unnecessary. In the feed at `GET /v1/compliance/activities`, each `claude_artifact_moved` activity, which records an artifact going into, out of or between folders, has a boolean field `moved_by_owner`.

A value of `true` means the artifact's owner did the moving; `false` means it was somebody else. The admin requests `activity_types[]=claude_artifact_moved`, keeps the rows where `moved_by_owner` is `false`, and reads `actor` on those rows to see who acted. The field is optional and can be null, so a missing value should not be counted as `false`.